Claude Code self-hosted environments keep some data local and send other data to Anthropic. Repository checkouts, build artifacts, secrets and any files a session creates or modifies stay on infrastructure the organization provisions. The conversation, however, goes to Anthropic for inference: prompts, responses and tool results, which can include code that Claude reads. The session transcript is also stored, so that a session can be picked up from any surface.